**Q: Porting a chat service from Claude Opus 5 to Claude Sonnet 5. It appends system-role entries to `messages[]` mid-chat. Will that carry over?**

No. Mid-conversation system messages, meaning `{"role": "system", "content": "..."}` entries inside `messages[]`, are not available on Claude Sonnet 5, although Claude Opus 5 accepts them. On Claude Sonnet 5, put operator instructions in the Claude API's top-level `system` field:

```json
"system": [{"type": "text", "text": "<operator instructions>"}]
```

Plan for one consequence: top-level `system` comes before the whole conversation history in the prompt, so editing it partway through a chat makes every cached turn get processed again uncached.

The gap is specific to that version. Claude Sonnet 5.5 and Claude Sonnet 5.6 do accept system-role entries in `messages[]`, with no beta header, on platforms that offer the feature.